**`LoggingMessageNotificationParams` fields (MCP, deprecated)**

`LoggingMessageNotificationParams` defines the params of the Model Context Protocol (MCP) `notifications/message` log notification, and it is deprecated as of protocol version 2026-07-28. The required `level`, of type `LoggingLevel`, gives the severity of the message. The required `data` holds what is being logged. The optional `logger` string names the logger that issued the message, and `_meta` is optional as well.

```ts
interface LoggingMessageNotificationParams {
  _meta?: NotificationMetaObject;
  level: LoggingLevel;
  logger?: string;
  data: unknown;
}
```